**I archived a few sessions and now they've vanished from my list call. I thought listing returned everything?**

By default it doesn't. List Sessions (`GET /v1/sessions`), part of the Managed Agents beta on the Claude API, leaves archived sessions out unless you ask for them. The boolean query parameter `include_archived` defaults to false; setting it to true adds archived sessions to the results:

```bash
curl "https://api.anthropic.com/v1/sessions?include_archived=true" \
    -H 'anthropic-version: 2026-10-21' \
    -H 'anthropic-beta: managed-agents-2026-04-01' \
    -H "Authorization: Bearer $ANTHROPIC_API_KEY"
```

So an archived session missing from a plain `GET /v1/sessions` call is expected behavior, and `include_archived=true` is the switch that brings it into the list.